From smallest to largest, text on a slide runs from muted captions at 10-12pt, through body text at 14-16pt and bold section headers at 20-24pt, up to bold slide titles at 36-44pt. A title is thus more than twice the size of the body copy beneath it. This type scale comes from the typography guidance that Anthropic gives Claude in the pptx skill, the PowerPoint skill in its anthropics/skills GitHub repository.